A developer of a recipe and meal-planning app has been comparing two logged Claude API requests by eye, trying to spot why Claude Haiku 5.5 loses its earlier reasoning between them.

The `prefix_diff.py` script from the preserved-thinking migration workflow does that comparison. Preserved thinking requires that the system prompt, tools and messages preceding a `thinking` block come back unchanged. Run the script on each conversation's first-break pair, meaning the two requests between which the history first changed. It prints one attribution line per edit, for example:

```
system[0] changed at char 78
messages[0] (user) content[0] (text) changed
messages[2] (user) content[1] (text) removed
```

The first line points at a character position in the system prompt, the second at altered text in the opening user message, and the third at a removed text block. Each corresponds to one site in the app's code.